**A claimed work item may have no secret**

Launch code for self-hosted Claude Managed Agents sandboxes (beta) should allow for a claimed work item that arrives without the credential Anthropic issues per session, because an item can carry one but does not always. Python code built on the SDK poller handles this by reading `work.secret or ""`, where `work` is the claimed item. SDK poller code finds the value in the item's `secret` field, spelled `Secret` in Go. A script launched by `ant beta:worker poll --on-work` looks somewhere else: the `secret` field of the JSON that arrives on its standard input.